**Q: New to this. Which Claude for Government audit events tell me about accounts being added or turned off, or an organization getting a new name?**

Look at the user and organization categories of the Claude for Government Compliance API, the read-only feed of administrative audit events. User events include `user.created`, `user.signed_in`, `user.role_changed`, `user.seat_tier_changed`, `user.deactivated`, and `user.reactivated`. Organization events include `org.created`, `org.renamed`, and `org.deactivated`. For your cases, `user.created` and `user.deactivated` cover accounts, and `org.renamed` covers the rename. These are examples from each category, and new types may appear later, so let your collector pass along types it doesn't recognize.